A meal-planning assistant should shrink weeks of chat into a summary yet keep the previous exchange and the user's newest message intact. Its developer has paused threshold compaction (the beta Claude Messages API feature that summarizes older context, with `"pause_after_compaction": True`) and needs to know how to assemble the next request.

The new list starts with an assistant message holding only the `compaction` block, followed by the last three messages. A second request then produces the actual reply. This Python SDK code assumes the block has a summary and the kept assistant turn has no `thinking` or `redacted_thinking` blocks; remove those if present.

```python
preserved_messages = messages[-3:]
messages = [
    {"role": "assistant", "content": [compaction_block]}
] + preserved_messages

response = client.beta.messages.create(
    betas=["compact-2026-01-12"],
    model="claude-opus-5-6",
    max_tokens=16000,
    messages=messages,
    context_management={"edits": [{"type": "compact_20260112"}]},
)
messages.append({"role": "assistant", "content": response.content})
```

`messages[-3:]` covers the prior exchange plus the current user message.